A birdwatching app handles two kinds of upload: ordinary camera shots and very wide stitched views of a shoreline. Its developer shrinks everything to Claude's longest allowed side and notices that the bird markers are right only on the stitched views.

Claude has two resize limits, and image shape decides which one binds. The edge limit (1,568 px on the standard tier, 2,576 px on the high-resolution tier) sets the final size only for elongated images, such as panoramas or tall phone screenshots. A 4000×500 panorama on the standard tier becomes 1568×196, costing just 56 × 7 = 392 visual tokens. For nearly all other photos and screenshots, the visual token budget runs out first (1,568 tokens standard, 4,784 high-resolution, counted as `⌈width / 28⌉ × ⌈height / 28⌉`), and the result is smaller than edge scaling predicts. The app needs to test both limits on every upload.